One broken listener script does not stop the others from loading in the email-agent demo, a TypeScript project in Anthropic's claude-agent-sdk-demos repository. The failure is written to the console as "Error loading listener" followed by the file name, and loading moves on to the next file. This isolation comes from the try/catch around each file's dynamic import in `ListenersManager`, the class that loads listeners. The import appends a `?t=` timestamp from `Date.now()` to the path:

```typescript
const module = await import(`${filePath}?t=${Date.now()}`);
```